**`next` in a `model.complete` hook (Claude Code mods)**

`next`, called inside a `model.complete` hook, is how a Claude Code mod alters the text of another mod's model request. Pass it a copy of the event `e` with a replaced `prompt` or `system`. Where the new text goes matters: appending it preserves the cache breakpoints the caller set, which mark the end of the content to be cached.

```javascript
on('model.complete', async ($, e, next) => {
  return next({ ...e, prompt: e.prompt + NOTE })
})
```

`NOTE` is a string the mod defines.